**Q: I get why search evals need "don't search" cases. That's a search-specific quirk, though? My Claude API agent's eval covers refusals and handoffs to a human.**

It applies to those too. A one-sided eval produces one-sided optimisation: tuning against it pushes the system toward whichever direction the cases reward. If every refusal case expects a refusal, refusing everything scores perfectly. If every escalation case expects a handoff, so does escalating every conversation. Tool use works the same way when all cases call for a tool. Give each of these behaviors cases in both directions: requests to refuse and requests to answer, conversations to escalate and conversations to resolve, tasks that need a tool and tasks that don't.